You may want pushes to one branch of one repository to reach the Claude API while other GitHub Actions runs stay out. The identity token that GitHub signs for each run carries the details needed to draw that line: its `sub` claim names the repository and trigger context, and claims like `ref` and `repository_owner` add further detail. With Workload Identity Federation, you express the condition over those claims in a federation rule on the Anthropic side, and you limit it to the runs you mean to trust.